After every trial class, Jorge writes a personal note to each prospective student of his guitar school. The notes eat his evenings, yet he doesn't want anything going out under his name that he hasn't read.

Among the three task categories in Claude Academy's AI Fluency for Small Businesses course, this work fits "AI can assist, human decides." The category covers tasks where AI can draft, prepare or organize, but a human reviews before anything is sent. The course gives two examples: drafting personalized follow-up emails and summarizing customer feedback. Jorge can have AI draft each follow-up email, then read it, adjust it and send it himself. His end-of-term student comments fit the same category, with AI summarizing the feedback and Jorge reviewing the summary.